**Decision Guide: Can Privacy and Security Be Skipped for This Launch?**

The launch-review skill in the Product Counsel plugin (product-legal, from Anthropic's anthropics/claude-for-legal repository) falls back on the Eight-Category Launch Review Framework when a team lacks its own. The framework, stored as seven-category-framework.md and adapted from internal product-legal practice, pairs every category with a key question and an auto-skip condition, which says when the category need not be reviewed. Its eight categories run from contractual commitments, privacy, security and IP through third-party interactions, regulatory / sector-specific and marketing claims to AI governance. This guide covers the second and third.

**Privacy: does anything about data change?**
- If the launch is pure UI, or pure infra without new logging, there are no data changes and privacy is skipped.
- Otherwise, ask whether there is new collection, a new purpose or new sharing. Identify the data touched, whether it is new or existing, whether the current privacy policy covers the purpose, and whether a new third party sees it.
- Decide whether a new notice, consent or assessment is required only after researching the privacy regimes of the affected users' jurisdictions. Common findings are left to the PIA skill in the privacy-legal plugin.

**Security: is there new attack surface?**
- A UI-only change with no backend skips security, but confirm the label first. A "UI change" that adds a new API call is not UI-only.
- Otherwise, check for new endpoints, new data at rest, new access paths and new auth requirements.
- Loop in the security team, because this is not legal's call alone. Legal makes sure the security review happened and that its findings are addressed.